A product manager with a quick legal question, a marketer who needs claims reviewed before shipping, and a general counsel or legal leader looking at an escalated item each have a different primary workflow: self-serve "is this a problem?" triage, claims review and feature risk assessment, in that order. Product counsel make up the fourth role, handling launch review, feature risk assessment and calibration maintenance. All four are the intended users of the Product Counsel Plugin (product-legal) from Anthropic's claude-for-legal repository.